**Contact form and buying agent: Anthropic's inbound sales before and after**

Carl Johnson, a sales development leader at Anthropic, compared the company's old inbound process with its Claude-powered buying agent in a September 30, 2026 article. The table follows his account. A BDR is a business development rep, the person who qualified incoming leads.

| | Old process | Buying agent |
|---|---|---|
| Entry point | The Contact Sales form | A simple chat on the Contact Sales and Pricing pages, inside the Claude.ai product, and in Anthropic's emails |
| First step | A BDR qualified the lead | The customer describes what the team needs, and the agent asks a few follow-up questions |
| Common questions | Plan cost, seat minimums and HIPAA contract requirements sometimes took multiple days to be answered | The agent answers questions on pricing, security and data, then recommends a plan and seat count |
| Next step | The lead passed to an account executive | A purchase, a hand-off or a quick answer |

Volume broke the old process. With tens of thousands of inbound requests each month, BDRs fell behind and spent their days on questions that the documentation already covered.

The agent's three endings serve different buyers. A purchase sends the buyer straight to checkout. A hand-off, used for larger or more complex deals, passes the buyer to a rep along with the full conversation details. Some customers need only a quick answer.

Johnson also described what changed for the people involved. Many of Anthropic's new self-serve Enterprise customers talked to the agent before buying, and the team found that those who did had a better understanding of their purchase. The sales team, meanwhile, was able to put most of its time into educating customers earlier in the buying journey, holding more live conversations and attending events in person.